A developer at a bicycle-parts shop has an agent that sorts the day's support tickets. Every night at eleven she opens her laptop and starts a session by hand, and on the nights she forgets, the morning team finds an unsorted queue.

Claude Managed Agents has a feature for this called a scheduled deployment. It runs an agent on a recurring cron schedule, and each time the schedule fires, a new session is created autonomously, with nobody there to start it. The feature suits work with a predictable cadence: nightly triage like hers, weekly compliance scans, or hourly monitors.

She creates the deployment once, in Python with `client.beta.deployments.create(...)`, naming her agent, its environment, the starting event and the schedule. Scheduled deployments are in beta and require the `managed-agents-2026-04-01` beta header, which the SDK sets automatically for these calls.